**Q: I'm writing both the client and the server for Model Context Protocol revision `2026-07-28`. Must my client call `server/discover` before anything else?**

No. Both ends are what MCP calls modern: each request carries version, identity and capabilities in its `_meta` field, and that pairing works with `server/discover` being optional for the client. Servers must implement the method, but the client can send any request directly. If the server doesn't support the requested version, it answers with `UnsupportedProtocolVersionError`:

```json
{
  "jsonrpc": "2.0",
  "id": 1,
  "error": {
    "code": -32022,
    "message": "Unsupported protocol version",
    "data": {
      "supported": ["2026-07-28", "2025-11-25"],
      "requested": "1900-01-01"
    }
  }
}
```

Your client then retries with a version that both sides support, picked from the `supported` list.